A travel-itinerary service changes its model from Claude Opus 4.6 to Claude Opus 5.6, and every request starts failing with a 400 error. Nothing else was edited, and the request still carries a fixed allowance for reasoning: `thinking={"type": "enabled", "budget_tokens": 10000}`.

That field is the cause. On Claude 4.7 and later models, the Claude API returns a 400 error for `budget_tokens`, which is spelled `budgetTokens` in the Java and PHP SDKs and `BudgetTokens` in C# and Go. Extended thinking, where the developer sets the budget, has to give way to adaptive thinking, where Claude determines how much to think. In Python:

```python
client = anthropic.Anthropic()

client.messages.create(
    model="claude-opus-5-6",
    max_tokens=16000,
    thinking={"type": "adaptive"},
    output_config={"effort": "high"},
    messages=[{"role": "user", "content": "..."}],
)
```

The `high` effort value is an example setting for thinking depth.